Archiving the workspace and deleting the user profile won't let you delete Anthropic's record of a customer's key, and the key can't be detached once it's attached. That permanence matters when a company on Claude Platform creates an Enterprise Frontier Safeguards workspace for a customer through the Admin API. The user profile and the bucket are always set on that call, while the key is included only if the company registered one, in the field `external_key_id`.